**Q: What skills do I actually get from AI Fluency for Scientists?**

The Claude Academy course AI Fluency for Scientists (beta) names three abilities you should have by the end.

The first is getting help with the analysis of sensitive data without sharing the data itself. The second is asking for answers you can check, meaning answers that show the code, the assumptions and the sources behind them. The third is handing off a whole workflow to an AI and then testing whether you can trust the result that comes back.

The course is aimed at working life scientists (bench, computational or clinical), needs no prior AI experience, and teaches mostly through short hands-on exercises in Claude.